**Q: Anthropic's docx skill builds Word files with the `docx` npm library, so I assume it loads an existing file with that library to edit it too?**

No. That library, also called docx-js, cannot open existing files, so the skill uses it only to create new documents. A `.docx` is a ZIP archive of XML files, and the skill in the anthropics/skills repository picks one of three approaches by task. Creating a document means writing a `docx` script. Editing one means unpacking the archive, changing `word/document.xml` and zipping it back up. Reading the content is done with pandoc:

```bash
pandoc -t markdown file.docx
```